**Converting a Zoom YUV pixel to RGB**

Getting RGB from a brightness value `y` and color values `u` and `v` starts with three offsets: `c = y - 16`, `d = u - 128` and `e = v - 128`. Red depends on `c` and `e`, blue on `c` and `d`, and green on all three. Each result must then be clamped between 0 and 255. The Zoom plugin's guide to raw video capture with the Windows Meeting SDK packages this integer arithmetic as a function named `YUVtoRGB`.

```cpp
int red   = (298 * c + 409 * e + 128) >> 8;
int green = (298 * c - 100 * d - 208 * e + 128) >> 8;
int blue  = (298 * c + 516 * d + 128) >> 8;
```